After a plugin from one GitHub repository broke several builds, Samuel, a DevOps lead, posted "please don't install from there" in the team chat. New hires kept missing the message.

Claude Code can enforce the request. A marketplace is a source from which plugins are installed, and the setting `blockedMarketplaces` blocks chosen sources across an organization. It works only in managed settings and is unset by default, so no marketplace is blocked. Samuel adds this to `managed-settings.json`:

```json
{
  "blockedMarketplaces": [
    { "source": "github", "repo": "untrusted/plugins" }
  ]
}
```

The value is an array of marketplace source objects, in the same forms that the allowlist setting `strictKnownMarketplaces` accepts. Claude Code checks the blocklist when someone adds a marketplace, and again on plugin install, update, refresh and auto-update.